**I've used PATCH for Zoom user updates so far, so I assume changing someone's email or password is PATCH too?**

Not for those. The Zoom Users API, as inventoried by the Zoom plugin in Anthropic's knowledge-work-plugins repository, uses PUT rather than PATCH for four user updates: email, password, status and presence status. Each has its own path and operation ID:

```
PUT /users/{userId}/email             userEmailUpdate
PUT /users/{userId}/password          userPassword
PUT /users/{userId}/status            userStatus
PUT /users/{userId}/presence_status   updatePresenceStatus
```

User status and presence status are separate endpoints. Presence status can also be read, with GET `/users/{userId}/presence_status` (`getUserPresenceStatus`). PATCH is the method for the general update at `/users/{userId}`.